`user_profile.enforcement_action_resolved` and its counterpart `user_profile.enforcement_action_opened` (Claude API organization webhooks beta, not currently sent) might arrive late or out of order. Act on the current state of the profile that you retrieve rather than on arrival order. Anthropic sends an event only after the user profile shows the change, so the retrieved profile reflects that change or a later one. Following a resolved event, the resolved action has already left the profile's `enforcement_actions` list of open restrictions and bans.